# Worked example: a screenshot-heavy session in Claude Code

A developer is fixing a web layout with Claude Code and pastes screenshots as she goes.

**An oversized first capture.** She pastes a full-page capture that measures 9000 pixels on its longest edge, and Claude Code answers:

```text
Image was too large. Double press esc to go back and try again with a smaller image.
```

A pasted or attached image has exceeded the API's size or dimension limits. The same problem can also surface as `API Error: 400 ... image dimensions exceed max allowed size`. For a single image, the API accepts up to 8000 pixels on the longest edge, so 9000 is over. She could resize the file before pasting it. She takes a tighter screenshot of the broken header instead.

**A removed image.** Later, this line appears:

```text
API Error: an image in the conversation could not be processed and was removed.
```

It tells her that the API refused one of the conversation's images, for example one over the size or dimension limits.

**Passing 20 images.** By the afternoon the conversation holds more than 20 images, and the allowance for the longest edge has dropped to 3000 pixels. An earlier 3500-pixel screenshot no longer fits:

```text
An image in the conversation exceeds the dimension limit for many-image requests (3000px). Run /compact to remove old images from context, or start a new session.
```

The pixel figure in this message is the limit named in the API's error. Because the message names `/compact`, she runs it at the Claude Code prompt. A new session with fewer images was her other option.